**Questions and answers: frontmatter and versions for skills from claude.ai and MCP servers**

Frontmatter is the YAML block at the top of a skill's `SKILL.md`. Claude Code handles it differently for a skill synced from a claude.ai account and for a skill provided by an MCP server.

*Does `allowed-tools` work in a skill synced from claude.ai?*
Yes, in Claude Code terminal, VS Code, and Agent SDK sessions on your machine. The field stops applying if your organization enables the `allowManagedPermissionRulesOnly` setting.

*Does `allowed-tools` work in an MCP skill?*
No. The server is the supplier of that content, so Claude Code disregards `allowed-tools` along with ten other fields: `disallowed-tools`, `hooks`, `model`, `effort`, `context`, `agent`, `background`, `shell`, `paths`, and `metadata`.

*Is a synced skill's description used exactly as written?*
Not on Claude Code v2.1.228 or later, which cleans the display text that a synced skill supplies. It drops control characters, and for text that Claude sees, the description included, it escapes angle brackets so the text can't pass for Claude Code's internal formatting.

*Which Claude Code version does each capability need?*

| Capability | Minimum version |
|---|---|
| Sanitizing a synced skill's display text | v2.1.228 |
| Skills from MCP servers | v2.1.331 |
| Skills from claude.ai connectors | v2.1.347 |

*How does Claude get an MCP skill's supporting files?*
Claude reads them from the server in the form of MCP resources.